A support team and an engineering team in the same Slack workspace may want Claude to follow different instructions or run on a different model, and a third team may want Claude off entirely. All of these choices are Claude Tag settings. Editing them one channel at a time in claude.ai is unnecessary, because the Claude Tag API (in beta, and limited to Claude Enterprise organizations) changes them on both channels and workspaces.